**30-60 days: the window for early AI results in retail**

Thirty to sixty days is the period in which a retailer should show its staff quick AI wins. The alternative, asking employees for multi-year faith, is the approach to avoid when a history of disappointing technology projects has made them skeptical. The 30-60 day recommendation appears among the measures for addressing skepticism in Anthropic's Enterprise AI Transformation Guide for Retail.